**Q: Hey all, hobby project on a tiny budget. I'd like Claude to summarize articles from a URL. Is that a paid add-on, and can I limit the damage if a page is huge?**

It isn't a paid add-on. The web fetch tool comes with the Claude API at no additional cost. What you pay for is the fetched content that becomes part of the conversation context, billed at the standard token prices of your model.

The risk is size: a link that turns out to be a very large document can consume an excessive number of tokens. Use the `max_content_tokens` parameter to put a ceiling on fetched content, choosing a value that suits your use case and budget. For scale, an average 10 kB webpage is roughly 2,500 tokens.